**Entra tenant got disconnected from our Claude Enterprise org. Which audit event?**

`org_entra_tenant_unlinked`. Claude Enterprise audit logs write it when a Microsoft Entra tenant is disconnected from the organization. Its `event_info` lists a single field, `entra_tenant_id`, which is the ID of the tenant that was disconnected. The Microsoft account hash (`signer_oid_hash`) and role ID (`role_template_id`) belong to the connect event, `org_entra_tenant_linked`, and aren't listed for the disconnect. If your organization uses customer-managed encryption keys, the "Export logs" button isn't available to you, and you get audit log events through the Compliance API instead.